Remesh is a research platform built around structured conversations, in which hundreds of real participants take part at once. A study on Remesh combines open-ended responses, where people answer in their own words, with polls and rankings. The platform also offers audience segmentation, which divides the participants into groups. Remesh has a connector listed in the Claude marketplace.